A specific Code of Conduct incident in the MCP (Model Context Protocol) community is not something the Governance Working Group deals with; such cases are handled by others. Similarly, the final say on a documentation page with an outside owner rests with that owner, so the Governance Working Group's role there stops at suggesting edits.